A support operations analyst has one brief customer call that her director wants in writing today. She also has last year's stored calls, which should all be transcribed eventually. Should both jobs be sent the same way?

Zoom AI Services Scribe has two processing modes, and the `scribe` skill in the Zoom plugin for Claude matches each to a kind of workload. Fast mode suits one short file. It is a synchronous call, `POST /aiservices/scribe/transcribe`. Batch mode suits stored archives or large sets of files. It is asynchronous: a job is submitted with `POST /aiservices/scribe/jobs`, and its progress is followed by polling job or file status or by receiving webhook notifications.

The single brief call fits fast mode, while the year of stored calls fits batch mode.